Each of Dmitri's TypeScript workers unpacks the project into a randomly named temporary folder, so no two runs share a path. He still wants any worker to pick up a saved conversation.

The Claude Agent SDK normally keys `SessionStore` entries, the transcripts mirrored to your own backend, by working directory. In the TypeScript Agent SDK v0.3.234 or later, Dmitri can set `CLAUDE_CODE_PROJECT_DIR_NAME` beside `CLAUDE_CONFIG_DIR` in a query's `env` option. The SDK then keys that query's store entries, along with its `resume` and `continue` lookups, by the name he chose instead of the directory.

A second step is needed. Standalone helpers such as `listSessions` and `deleteSession` accept no `env` option and read the process environment. Dmitri must also set `CLAUDE_CONFIG_DIR` and the same `CLAUDE_CODE_PROJECT_DIR_NAME` value in the host process environment.